**Q: I heard Anthropic's sales reps cut the prep time for executive briefings from six hours to one using Claude. Is that figure right, and how do they use it?**

That is the figure Anthropic gives. Its Enterprise AI Transformation Guide says executive briefing documents that previously took six hours to prepare now take one hour with Claude's assistance. Anthropic's account executives use Claude for Work daily for account management. They maintain project-based customer knowledge bases that include all meeting notes, preparation documents and relevant research. Anthropic also describes Claude turning rough drafts into polished, executive-ready communications while keeping an appropriate tone and messaging.